Priya maintains internal tools for a logistics team and is packaging three outside connections into one Claude Code plugin: a hosted service with a browser login, an API that issues tokens, and a database server started as a Python command. She wants one place that explains how each should prove who the user is.

The plugin-dev toolkit in the anthropics/claude-plugins-official repository has that guide. Its mcp-integration skill includes an authentication reference for MCP (Model Context Protocol) servers in Claude Code plugins. The reference covers automatic OAuth, token-based authentication with Bearer tokens, API keys or custom headers, environment variables for stdio servers, and dynamic headers produced by a helper script. MCP servers support several methods depending on server type and service requirements, so the reference advises choosing the one that best matches the use case and security requirements. Priya can choose separately for each of her three connections.